Some migrations to Claude Haiku 5.5 have a longer checklist than others. Beyond everything required when leaving Claude Haiku 4.5, which is applied first, these projects also update the model ID, the code execution tool version, the text editor tool version, the stop reasons they handle, their treatment of trailing newlines, and their prompts. The longer list applies to Messages API code that calls Claude Haiku 3.5 or Claude Haiku 3, two models now retired on Amazon Bedrock, Claude Models on Google Cloud (Google managed), and the Claude API.